**Q: Why does `/draft-offer` want the new hire's location? I figured it's because pay and benefits depend on it.**

You figured correctly. The `/draft-offer` skill, which drafts offer letters as part of the HR plugin (`human-resources`) in Anthropic's `anthropics/knowledge-work-plugins` repository, lists location among the inputs it needs and gives the reason in parentheses: "Where will they be based? (affects comp and benefits)". "Comp" is short for compensation, so both pay and benefits are affected. Location is one of six inputs, alongside role and title, level, compensation, start date and hiring manager. It also appears in the draft itself, where the Terms section has a Location line for office, remote or hybrid.